Moving content from a bundled file into the main `SKILL.md` is worth considering when Claude keeps rereading that file, a pattern called overreliance. Rethinking the layout of an Agent Skill on Claude Platform is worth considering when Claude's reading order surprises the author, because an unexpected exploration path might reveal a structure that only seemed intuitive. Neither revision should start from a guess. Both come from the practice of observing how Claude navigates Skills in real use.